`MCPServer("hello-server")`, imported from `mcp.server`, is the Python server inside the sample `hello-mcp` Deployment and Service, meant for testing a Helm-deployed Claude Platform MCP tunnel (research preview) when no other MCP server is available. It exposes a single tool, `hello`, over streamable HTTP on port 9000.

```python
from mcp.server import MCPServer

mcp = MCPServer("hello-server")


@mcp.tool()
def hello(name: str = "world") -> str:
    """Say hello to someone."""
    return f"Hello, {name}!"


if __name__ == "__main__":
    mcp.run(transport="streamable-http", host="0.0.0.0", port=9000, stateless_http=True)
```

In the chart's `values.yaml`, set `gateway.config.routes` to `echo: http://hello-mcp:9000`.